`Anthropic.Foundry` 0.8.0, a release of the Anthropic C# SDK's Foundry package dated 2026-10-14, gave the client native support for OpenTelemetry tracing. The SDK's spans (trace records) could be collected through an application's tracer provider once the `com.anthropic.sdk.csharp*` source was added to it. The same release also provided a client option and an environment variable for switching the tracing off.